A market-research firm has an agent on Claude Managed Agents that reads one chart per session. Charts submitted one at a time through the day cost slightly more each than charts processed back to back, and the developer cannot see why.

Prompt caching, which reuses repeated prompt content, explains the pattern. On Claude Managed Agents, a session's first request gets the agent's shared system prompt and tools from the cache if another session of that same agent ran within the previous 5 minutes. In Anthropic's runs of Chartography, a chart-reading benchmark, an isolated chart cost about $0.03 USD extra with Claude Opus 5 or Claude Opus 5.5, and about $0.12 USD extra with Claude Fable 5.1. Where charts can wait, the firm can group them so sessions of the same agent follow each other within 5 minutes.